**Wrong and right: three code pairs from the Skills cookbook**

The CLAUDE.md file of the Skills cookbook in anthropics/claude-cookbooks contrasts failing code with working code for Claude's Skills feature, which generates documents such as Excel workbooks. Three of its contrasts are compared here.

*Where the request is sent.* The `betas` parameter names the beta features that a request uses, and `client.messages.create()` does not recognize it. Any request that passes `betas=[...]` belongs in the beta namespace.

```python
# Wrong
response = client.messages.create(container={...}, betas=[...])

# Correct
response = client.beta.messages.create(container={...}, betas=[...])
```

*Where the beta headers go.* CLAUDE.md lists three required headers for Skills requests: `code-execution-2025-08-25`, `files-api-2025-04-14` and `skills-2025-10-02`. Placing the Skills beta in the client's `default_headers` affects all requests, and every one of them then requires code execution. Passing the betas per request avoids that.

```python
# Wrong (affects all requests)
client = Anthropic(default_headers={"anthropic-beta": "skills-2025-10-02"})

# Correct (per-request)
response = client.beta.messages.create(
    betas=["code-execution-2025-08-25", "files-api-2025-04-14", "skills-2025-10-02"],
    ...
)
```

*How the downloaded bytes are read.* A call to `client.files.download(file_id)` returns a `BinaryAPIResponse`, and that object has no `.content` attribute. Reaching for it raises `'BinaryAPIResponse' object has no attribute 'content'`. The bytes come from `.read()`.

```python
file_content = client.files.download(file_id)

# Wrong
with open(path, 'wb') as f:
    f.write(file_content.content)

# Correct
with open(path, 'wb') as f:
    f.write(file_content.read())
```